# Full viewer and lite report compared

Two builders in the claude-api skill can turn the same eval results into `report.html`. The full viewer is `build-report.mjs`, which is not extracted with the skill and is usually absent. The lite builder is `build-report-lite.mjs`, which is always extracted. They differ most in how they treat artifacts and unusual data.

| Capability | Full viewer | Lite report |
|---|---|---|
| Input PDFs and images, computer-use screenshots, generated HTML/SVG/plots, model-written files | Prebuilt rendering | Not rendered; the trace file is linked and the user opens the `ref` paths |
| Custom adapter for results in another shape | Available | Not available |

Two further behaviors belong to the full viewer. First, it embeds attachment files smaller than about 2 MB inside `report.html` and leaves bigger files as download links. Second, it scans an assistant turn's `content` for fenced blocks tagged `html`, `svg` or `json` and gives each one a "> Render" toggle automatically. That toggle is withheld on turns that already carry attachments.

A runner does not need to know which builder will read its output, provided that it follows two habits:

- **Keep every attachment `ref` relative to the flow root** (the `.claude/hillclimb/<flow>/` directory). The path has to work both when the full viewer loads it and when a person follows it from a trace file linked in the lite report.
- **Check field names against `shared/evals/report/SCHEMA.md`.** It is the skill's field reference when results land in a different shape. Since adapters exist only for the full viewer, a project that has just the lite builder cannot rely on one.